To prepare a handoff for one case only at a law school clinic, a user passes a case identifier. To name a semester, the user passes the year and term, and without that argument the current semester is used. Both options are optional and take these forms:

```
--case=[case_id]
--semester=YYYY-term
```

They are the two arguments of `/semester-handoff`, the end-of-semester handoff skill in Anthropic's legal-clinic plugin, Claude for Law School Clinics.